**Does our image push script need an `onprem` variant of the server image name?**

*Our self-hosted Claude Managed Agents cluster on Kubernetes goes back to 0.13 and runs with `earlierNames: true`. I figured the image and namespace follow the old naming too.*

They don't. The image is `cma-server-image` and the namespace is `cma-server` regardless of that setting, so leave both as documented in your script. `earlierNames` lives in the server values file and is relevant to deployments first installed at release 0.15.0 or earlier, when the name `cma-onprem` was used where later releases use `cma-server`. Setting it to `true` preserves the old names of your Kubernetes objects, such as the server's Deployment, its Jobs and its Secrets, through every upgrade that follows.